Receiving another participant's data in a Zoom Video SDK session means subscribing to that participant's pipe or canvas, according to the Linux architecture guide in the Zoom plugin for Claude. In the example below, the application takes a remote user's video pipe and subscribes a delegate to it. Controlling the application's own streams and actions is a separate job, and it belongs to the SDK's helpers, the objects returned by calls such as `getVideoHelper()`.

```cpp
// Subscribe to remote user's video
IZoomVideoSDKUser* user = /* get from onUserJoin */;
IZoomVideoSDKRawDataPipe* pipe = user->GetVideoPipe();
pipe->subscribe(ZoomVideoSDKResolution_720P, videoDelegate);
```